**Q: If a search turns up a retailer's page showing a children's medicine label, is that enough for Claude Opus 5.6 under the medication dosing block?**

Finding the label is only the first step. Anthropic's medication dosing block is `<medical_guidance>` text for your system prompt. When the app gives Claude web search, such as the web search tool, the block has Claude look up the product's label before answering a question about a child's over-the-counter dose. The Claude Opus 5.6 and Claude Fable 5.2 versions add a check: Claude confirms what it found against an official copy of that same label, with DailyMed named as an example. Plan for the cost, because checking the label before replying makes these answers slower and adds search charges.